A data analyst at a logistics company asks Claude in Slack to pull figures from a dashboard that the team hosts on its own domain. The company has connected a Google Cloud identity, so she expects the call to be signed in. Claude reports HTTP 403: "request blocked: this Google credential only works for requests to Google API hosts".

The message comes from Claude Tag's federated agent access, the feature through which admins connect a gateway, AWS role, Google Cloud identity, or authorization server for Claude to use. It means Claude tried to send a Google Cloud credential to a host that Google doesn't serve. That credential is attached only to `googleapis.com`, its subdomains, and subdomains of `clients6.google.com`. A host such as `storage.googleapis.com` qualifies. The team's own dashboard domain doesn't, so the request is blocked.